Network access patterns are rated High concern in the enterprise risk tier assessment for Agent Skills, because they are a potential data exfiltration vector. The indicator covers URLs, API endpoints and network calls. The review checklist turns it into two tasks. First, search the Skill's scripts and instructions for `http`, `requests.get`, `urllib`, `curl` and `fetch`. Second, if the Skill references external URLs, verify that they point to expected domains.